**Q: I'm writing the handler for Zoom's RTMS webinar event, and naturally I'm reading `webinar_uuid` from the payload. That's the right field, isn't it?**

It isn't. Webinar payloads use `meeting_uuid`, not `webinar_uuid`, a point the RTMS webhooks reference in the partner-built Zoom plugin (anthropics/knowledge-work-plugins) flags explicitly. Zoom Webinars runs on a General App, with `webinar.rtms_started` as the start event and `webinar.rtms_stopped` as the stop event. The start payload looks like this:

```json
{
  "event": "webinar.rtms_started",
  "payload": {
    "account_id": "account_id",
    "object": {
      "meeting_id": "meeting_id",
      "meeting_uuid": "meeting_uuid",
      "host_id": "host_user_id",
      "rtms_stream_id": "stream_id",
      "server_urls": "wss://rtms-sjc1.zoom.us/...",
      "signature": "auth_signature"
    }
  }
}
```

The signature and connection flow for webinars are identical to those for meetings.